A laundromat chain's machine-status MCP tool includes the incoming request headers in its error messages. The developer saw the agent's token blanked out in one of them and assumes the stored key gets the same treatment.

It doesn't. A self-hosted Claude Managed Agents server handles the two values differently. The agent token, the short-lived token it signs to name the agent, is replaced with `[agent token removed]` when an MCP server simply echoes it. A secret stored in a vault is not removed from a tool result, even when the echo is just as simple.

With an `agent_token_header` entry, which sends both values, an error that repeats the headers would have the token masked and the vault secret intact in the result. The fix for the laundromat is to stop the tool from repeating the secret.